A school board member reading about a tutoring vendor wonders whether a company that works faster with AI has loosened its care for young users. Tim Novikoff, founder of Super Teacher, an AI tutoring platform for elementary schools, addressed this in Anthropic's case study: "We take no risks with children, or their data and privacy." He added, "Claude helps make our engineering team and lesson creators more productive without compromising our commitment to safety and quality." These are the founder's statements about his own company. The practice behind them is human oversight: Super Teacher's safety bar requires explicit human review and approval before any code or content reaches children.